**Q: A tutorial I'm following sends `mcp-client-2025-04-04` to connect Claude to a remote Model Context Protocol (MCP) server. Is that header still the one to use?**

No, that version of the MCP connector is deprecated. The connector, a beta feature that lets the Claude Messages API reach remote MCP servers with no separate MCP client, has a migration path that moves requests to `mcp-client-2025-11-20`. You can recognize the old format by a `tool_configuration` object placed inside each `mcp_servers` entry:

```json
{
  "mcp_servers": [
    {
      "type": "url",
      "url": "https://example-server.modelcontextprotocol.io/sse",
      "name": "example-mcp",
      "authorization_token": "YOUR_TOKEN",
      "tool_configuration": {
        "enabled": true,
        "allowed_tools": ["example_tool_1", "example_tool_2"]
      }
    }
  ]
}
```

Changing the header is only part of the update. Those tool settings also move out of the server entry and into an `mcp_toolset` object in the request's `tools` array.